**What happens in Claude Tag when the token response includes an `instance_url`?**

The access token gets tied to that URL's host. For an `oauth2_jwt_bearer` credential, Claude Tag exchanges a signed JWT at your `token_endpoint`. If the reply carries an `instance_url`, as Salesforce's does, the access token goes only to the host named in that URL, even when `allowed_hosts` lists others.

That host must also appear in `allowed_hosts`. If it doesn't, no request from Claude gets the token at all. Before creating the credential, find the host your service returns in `instance_url` and list it. The Claude Tag API is a beta feature for Claude Enterprise organizations only.